**Q: Purview labels in Claude Enterprise: what can I actually do with them?**

Three things, according to Anthropic's December 9, 2026 announcement. First, you can block content with chosen Microsoft Purview sensitivity labels in the Microsoft 365 connector and in Claude for Microsoft 365. Second, inference hooks, which connect Claude to the data security tools your organization already uses, can check files uploaded to chats and projects in real time. Third, the Compliance API shows labels retroactively on files that users have uploaded. Each has limits: blocking doesn't cover all files or surfaces, file checks don't cover every file or Claude surface, and the Compliance API doesn't cover every label or upload.